A spreadsheet of project names and guessed cost centers is how a theme park operator's developer has been answering finance each quarter. Staff work in dozens of claude.ai projects under Claude Enterprise, and finance wants to know which budget pays for each one.

Project tags, a beta feature for Claude Enterprise organizations, answer that question directly. A project tag is a label that the organization puts on a claude.ai project, built from codes it already has. The ride maintenance project might get `cost_code` set to `CC-4410`. Reports then group Claude Enterprise usage and cost by project tag, so finance reads spend by the same cost centers it uses everywhere else. The developer's own systems can set the tags through the Admin API, sending the `ce-project-tags-2026-10-09` beta header on each request.